### Why a streaming tool agent has two nested loops

Python code that streams a multi-turn tool conversation with Claude often shows one loop inside another. The outer loop advances through turns, and the inner loop reads the events of the current turn. This shape comes from the beta tool runner in the Claude API's Python SDK: passing `stream=True` to `client.beta.messages.tool_runner(...)` makes every iteration of the runner produce a stream. After the inner loop, the whole message for that turn is available from the stream's `get_final_message()`.

```python
for stream in runner:        # one stream per turn
    for event in stream:     # events within the turn
        handle(event)
    turn_message = stream.get_final_message()
```